**Writing `content` for a running result**

The `content` of a running result, the `tool_result` with `"status": "running"` used by Claude API async tools, should carry two things: a statement that the work is still running, and whatever identifies the work, such as a job ID.

```json
{
  "type": "tool_result",
  "tool_use_id": "toolu_01",
  "content": "Started job 12. The tests are still running.",
  "status": "running"
}
```

Claude needs the ID if another of your tools accepts one, for example to cancel the work. When several calls run at once, repeat the ID in each late result (the output sent afterward). Async tools require a model that supports them.